**Five mistaken beliefs about Claude Files API uploads in PHP**

Each belief below concerns `$client->files->upload()` in the Anthropic PHP SDK (0.43.0 or later, no beta header).

**"A path string makes the SDK open the file."** The `file:` argument does accept a string, but treats it as the contents. With `file: 'notes.txt'`, the stored file contains the text `notes.txt` and nothing from disk.

**"An open handle is good enough."** Passing the result of `fopen()` directly raises a `TypeError`. The handle has to be wrapped in a `FileParam`:

```php
use Anthropic\Core\FileParam;

$file = $client->files->upload(
    file: FileParam::fromResource(fopen('notes.txt', 'r'), contentType: 'text/plain'),
    expiresInSeconds: 3600,
);
```

**"The expiry can be extended if the work runs long."** `expiresInSeconds`, the argument that makes a file temporary, is fixed by the upload call. No later change is possible, and a message that references the file after expiry fails.

**"Expired means deleted."** Expiry is not a guaranteed-deletion control. Anyone planning to use it for data handling should first read File expiration at `https://platform.claude.com/docs/en/build-with-claude/files.md`.

**"`expiresAt` always comes back the same way."** This field reports a file's expiry time, and its presence depends on the header. A request that still sends the old beta header `files-api-2025-04-14` receives it only when an expiry was set. A call through `$client->files` without the header gives `null` for a file that has no expiry.